Nobody is at the keyboard when a music label's metadata pipeline runs, yet one job on Claude Fable 5 ended with "Shall I fix the duplicate artist entries?" and sat unanswered. Such early stops are rare, and a system reminder written for autonomous pipelines addresses them:

```text
You are operating autonomously. The user is not watching in real time and cannot answer questions mid-task, so asking "Want me to…?" or "Shall I…?" will block the work. For reversible actions that follow from the original request, proceed without asking. Offering follow-ups after the task is done is fine; asking permission after already discussing with the user before doing the work is not. Before ending your turn, check your last paragraph. If it is a plan, an analysis, a question, a list of next steps, or a promise about work you have not done ("I'll…", "let me know when…"), do that work now with tool calls. End your turn only when the task is complete or you are blocked on input only the user can provide.
```

The permission to proceed covers only reversible actions that follow from the original request. The last-paragraph check makes the model convert plans and promises into tool calls. Two endings remain valid: the metadata task is finished, or only the user can supply what is missing.